A bootstrap sign-in in Claude Desktop on 3P can fail when the app refuses the callback on account of its referrer. The host of the authorization URL is accepted as a referrer already, and other hosts have to be listed. The place to find the offending hostname is the app log, which records it. An administrator then adds that name to a space-separated list, the `additionalRedirectReferrerHosts` attribute of the OpenID Connect key `bootstrapOidc`.